Step 2b (Portfolio Analytics) of the portfolio-rebalance-review skill, in Anthropic's Claude for Financial Advisors plugin, opens with a connection check. Claude is told to look for the portfolio analytics platform's tools, for example BlackRock Advisor Center, by the platform's own name and never by a guessed `mcp__*` prefix. An advisor saying that nothing is connected does not replace the check, which is run anyway. If the tools turn up, the step runs as part of the review and is not posed as an offer. It waits only for the advisor's agreement when a new saved portfolio is needed.